# Questions and Answers: Adding User Events to a Zoom Webhook Integration

These answers draw on the webhook subscriptions reference of the Zoom plugin in Anthropic's knowledge-work-plugins repository.

**Which user events can I subscribe to?**
Five are listed: `user.created` for a newly added user, `user.updated` for changed details, `user.deleted` for a removed user, plus `user.deactivated` and `user.activated`.

**How do I see what I already receive?**
Send `GET /webhooks/options` to the Webhook Subscriptions API, which returns the endpoint URL and the events list. On the same path, `POST` creates a subscription from `notification_endpoint_url` and `events`, and `PATCH` updates one from an `events` array.

**What does the update look like?**
The plugin's example uses axios, and when adding events it sends the existing ones along with the new:

```javascript
async function updateWebhookSubscription(accessToken, events) {
  const response = await axios.patch(
    'https://api.zoom.us/v2/webhooks/options',
    { events },
    {
      headers: {
        'Authorization': `Bearer ${accessToken}`,
        'Content-Type': 'application/json'
      }
    }
  );
  return response.data;
}

await updateWebhookSubscription(token, [
  'meeting.started',
  'meeting.ended',
  'recording.completed',
  'user.created',  // New event
  'user.deleted'   // New event
]);
```

**What happens when a notification arrives?**
The plugin's Express handler loads its secret from the environment variable `ZOOM_WEBHOOK_SECRET` and checks the signature. It answers 401 "Unauthorized" if the check fails. Otherwise it switches on the body's `event` field and answers 200 "OK".

**How is the signature computed?**
The example builds this message:

```javascript
const message = `v0:${req.headers['x-zm-request-timestamp']}:${JSON.stringify(req.body)}`;
```

It hashes the message with HMAC-SHA256 under the webhook secret, takes the hex digest, adds the prefix `v0=`, and compares the result with the `x-zm-signature` header.